**Q: `client.beta.sessions.events.tool_runner()` wants a `tools` list. Where do I get bash, read, write and the rest in Python? And where do the skills end up?**

With the session tool runner for Managed Agents self-hosted sandboxes (beta), you set up `AgentToolContext`, the execution context for tool calls, yourself. Then you pass it to the agent toolset function:

```python
from anthropic.lib.tools.agent_toolset import (
    AgentToolContext,
    beta_agent_toolset_20260401,
)

async with AgentToolContext(
    workdir="/workspace", client=client, session_id=work.data.id
) as env:
    # skills downloaded to /workspace/skills/<name>/
    tools = beta_agent_toolset_20260401(env)
```

Here `client` is your Anthropic SDK client and `work` is the claimed work item, whose `data.id` supplies the session ID. The resulting `tools` list is what the tool runner takes. Because the working directory is `/workspace`, each skill is downloaded to `/workspace/skills/<name>/`.